The refresh-on-read rule of Claude prompt caching says that every read of a cache entry restarts its timer, with no charge added for the restart. It covers both TTL (time-to-live) settings, 5-minute and 1-hour. One consequence is that a 5-minute entry has no fixed end: as long as requests with the same prefix keep starting less than 5 minutes apart, each one renews the entry and it stays warm indefinitely.